Tier 3 of the Claude for Manufacturing access ladder, a custom MCP wrapper over a documented API, calls for three checks before committing. First, does the customer's license tier include API access? Some ERP vendors charge separately for it; finding out late costs a week, and it is the single most common surprise at this tier. Second, the API's rate limits are compared with the data volume the skills actually need. Third, the auth model and token lifetime are examined, since a token expiring every 90 days needs a renewal path the customer knows about.